The Azure-hosted variant of Microsoft Foundry, named Microsoft Foundry (hosted on Azure), lists threshold compaction as a Messages API beta. Its Opus entries are Claude Opus 5.5, Claude Opus 5 and Claude Opus 4.8. Its Sonnet entries are Claude Sonnet 5.6, Claude Sonnet 5.5 and Claude Sonnet 5, and Claude Haiku 5.5 completes the set. With any of them, the API can summarize older context automatically at a token threshold.